The person who runs trading at a wealth firm notices that thirty families all need to sell the same bond fund, and she asks whether one review could roll those sales into a single combined order. The practice is called block trading, meaning trading the same security across many households at once. The portfolio-rebalance-review skill in Anthropic's Claude for Financial Advisors plugin does not cover it. The skill has a single-household design, so block trading is out of its scope. As part of the execution feasibility check that precedes the final draft plan, the skill tells Claude to note block trading as a known limitation and not to attempt to aggregate trades across households. Each review therefore produces a draft plan for the one household or account that the advisor named.